**Q: Quick check before I brief my team: Anthropic's Investment Banking Plugin has seven slash commands, right?**

That's right. The Investment Banking Plugin in the anthropics/financial-services repository has seven slash commands. Four of them take a company, two take a deal, and one takes no argument:

```
/one-pager [company]
/cim [company]
/teaser [company]
/buyer-list [company]
/merger-model [deal]
/process-letter [deal]
/deal-tracker
```

The bracketed word marks what you supply after the command. In order, the commands produce a one-page strip profile for pitch books, a draft Confidential Information Memorandum (CIM), an anonymous one-page teaser, a buyer universe, an accretion/dilution analysis, bid instructions and process correspondence, and tracking of live deals.